Diego is building an internal admin page for his company's Claude platform account. One dropdown lets a colleague pick a geography for running the model, and he has to decide which options to list. He wonders whether to add entries for individual countries or continents.

The type that answers this in the beta Workspaces API on the Claude platform is `BetaAllowedInferenceGeo`. It takes one of exactly two string values:

```
BetaAllowedInferenceGeo = "global" or "us"
```

His dropdown therefore needs two entries, one that sends `"global"` and one that sends `"us"`. Both strings are lowercase. Diego can label the options however he likes on screen, but the value behind each label has to be one of those two, since the type defines no third geography.